# Timeline: the opening minutes of a first ip-legal setup

`ip-legal` is the intellectual property plugin in Anthropic's GitHub repository `anthropics/claude-for-legal`. Its cold-start-interview skill learns how a lawyer's practice works and records the result. For a user who has never configured any of the legal plugins, the skill's instructions give Claude the following sequence.

**1. Install scope check.** Before the orientation, Claude looks at the working directory. If it sits inside a project, Claude says once that the plugin may be project-scoped and so able to read only files in that directory. The user then confirms one of two options: carry on and move files into the folder, or pause and reinstall user-scoped as QUICKSTART.md describes. When the working directory is the user's home directory, Claude skips this step without comment.

**2. The preamble.** Claude opens with a "fork-first" preamble of 3-4 short lines, the fork being the choice between two setup paths. It says that `ip-legal` serves people who manage trademarks, copyrights, patents, trade secrets and open source obligations, and that it covers clearance, enforcement, portfolio tracking and IP clauses in agreements. Anyone working in another area is sent to `/legal-builder-hub:related-skills-surfacer`.

**3. The fork.** The first question is quick (2 minutes) or full (15 minutes). A user can upgrade any time with `/cold-start-interview --full`.

**4. The orientation.** Once the user has picked, Claude gives a fuller one-paragraph orientation.

**5. Company questions.** Because `~/.claude/plugins/config/claude-for-legal/company-profile.md` does not yet exist, Claude asks about the company and writes that file, following the template `references/company-profile-template.md` in the plugin root. It tells the user: "I've saved your company profile — the other legal plugins will read it and skip these questions."

**6. Plugin-specific questions.** The interview continues with the questions that belong to `ip-legal` alone.